**Q: Self-managed Kubernetes, cluster-internal issuer URL, nothing Anthropic can fetch. Can Claude API federation still verify our tokens?**

Yes. Register the Workload Identity Federation issuer with the `inline` JWKS mode and supply the public keys yourself:

```json
{ "type": "inline", "keys": [...] }
```

Pass the array of JWK objects, meaning the `keys` array from your JWKS document and not the wrapper object around it. Anthropic makes no outbound request in this mode, and `issuer_url` serves only for comparison with the JWT's `iss` claim. The mode suits air-gapped environments, self-managed Kubernetes clusters with cluster-internal issuer URLs, and teams that want explicit control over key rotation. Keys don't refresh automatically, so update the issuer configuration when they rotate.